`always_allow` skips checking altogether: under this Claude Managed Agents (beta) permission policy, tool calls simply run. Apply it to an MCP server only when you trust that server. Its reach also extends past the tools that exist today. A policy placed in `default_config.permission_policy` on the `mcp_toolset` entry covers the server's current tools and any tools that the server adds later, so with `always_allow` those later additions run without a check too.